**Q: I opened a fresh Claude Code session, ran `/ship`, and my PR ended up titled "Update greet.py and 1 more". Why such a bland title, and how do I avoid it?**

That line is a fallback. `/ship`, the command that opens a pull request or merge request, uses it for the title or the commit message when Claude can't write one from the session's conversation. A session in which you never discussed the change is a typical case. For this pull request, edit the title and description on your code host. Next time you have two options: run `/ship` in the session where you made the change, or commit the work yourself first, on a branch other than the default branch.